**When did Dreams pick up the Claude 5-numbered models?**

*My notes on Dreams are old, and I had written down that Claude Fable 5 wasn't an option. I'd like to fix the timeline.*

Your note needs updating. On July 10, 2026, Dreams added support for two models, Claude Fable 5 and Claude Sonnet 5. A later release on August 1, 2026, added Claude Opus 5 to the models that Dreams supports. Dreams was labeled a research preview in both announcements, so keep that status beside the dates in your notes. For the timeline: Claude Fable 5 and Claude Sonnet 5 arrived together on July 10, 2026, and Claude Opus 5 followed on August 1, 2026.